**Q: First time building my own results view for a Claude hillclimb. What order do I do things in, and where do the figures come from?**

Start by running the report builder, the script that produces `report.html`. Your page comes second, and its script computes every number from the run's files:

- `results.jsonl` for the results
- `_state.json` for the split and the best variant
- `errors.jsonl` for errors
- `vN/change.*` for each variant's change

No figure is typed in by hand, not even one you remember from the run. The order matters because the builder writes `trajectory/scores.tsv`, the per-case scores your page should use. When a cost can't be computed, print "not measured" and never `$0`.